Sixteen tools are available to Claude when it manages eSignature workflows in a SignNow account. Two have names starting with "list", namely `list_all_templates` and `list_documents`. The set also contains `send_invite` and `send_invite_from_template`, along with `create_from_template` and `update_document_fields`. All of these belong to the SignNow MCP server, listed as the SignNow plugin on the Claude marketplace.